**One model, several names in the report**

A cloud administrator collects usage from agents that run through different API providers. The same model appears under different strings, and he maintains a hand-written lookup table to merge the rows.

Two keys in the Python Agent SDK's `ModelUsage` entries (the values of `ResultMessage.model_usage`) help here. `canonicalModel` is the canonical model ID used for the pricing lookup, and it may differ from the raw string the entry is keyed by, such as a provider-specific ID or an alias. `provider` names the API provider that served the model, such as `firstParty`, `bedrock`, `vertex`, `foundry`, `anthropicAws`, `mantle` or `gateway`. Either key can be missing, so his grouping code needs fallbacks.

```python
def group_keys(msg):  # msg is a ResultMessage
    for raw_name, u in (msg.model_usage or {}).items():
        yield u.get("canonicalModel", raw_name), u.get("provider")
```